Dice is a listing in the Claude Marketplace, found at claude.com/marketplace/plugins/dice. Its tagline reads "Find active tech jobs on Dice". Once added to Claude, it opens up Dice's database of active tech jobs, and the user searches that database through conversational AI search, describing the kind of role they want in a chat with Claude.